A front-end designer is drawing a dashboard for a startup that runs agents on Claude. Each deployment will get a colored badge showing its state, and she asks the developer how many badge colors she needs to prepare.

Two are enough for the lifecycle status. In the beta Deployments API for Managed Agents, that status has the type `BetaManagedAgentsDeploymentStatus`, described as the lifecycle status of a deployment, and it takes one of two string values:

```
BetaManagedAgentsDeploymentStatus = "active" or "paused"
```

The developer maps `"active"` to one badge and `"paused"` to the other. Because the type allows only these two lowercase strings, the dashboard's status logic is a simple choice between them.